Kenji likes to approve every push, so he configured Claude Code to ask before running `git push`. After finishing a change in a terminal, he sees it pushed in his GitHub clone, while in his Bitbucket clone nothing is committed.

Both results match how `/ship` works. `/ship` is the Claude Code command that can commit, push, open a pull request, and review it. With an ask rule on `git push`, or a managed hook on shell commands, its behavior in a terminal depends on the host:

- **GitHub**: `/ship` still commits and pushes.
- **GitLab, Bitbucket, and Azure DevOps**: `/ship` leaves the commit and push to you.

On GitHub, Kenji can stop it by pressing `Esc` within a few seconds of the line ending `(esc to cancel)`. On Bitbucket, he commits, runs `git push -u origin <branch>`, opens the pull request, and types `/ship`.